`eager_input_streaming` is the setting that turns on fine-grained streaming for tool use in the Claude Messages API. Fine-grained streaming applies to the parameter values of a tool call, meaning the values Claude writes into the `input` of a `tool_use` block. A developer enables it on individual tools, so in a request that defines several tools, the choice is made separately for each one.